**Does the litigation-legal profile stay the way I set it up, or does it get better over time?**

The plugin's cold-start-interview skill, in Anthropic's claude-for-legal repository, tells Claude to close setup with a note headed "Your practice profile learns." The practice profile is the file of answers written during setup, and the note says it gets better as you use the plugins. When a skill's output feels off, that is usually a position to tune, and the note says the output will tell you which one. It ends with its own claim about timing: "Ten minutes of setup gets you a working profile. A month of use gets you one that reads like you wrote it yourself."